**MCP tunnel chart 2.0.0: migration checklist from 1.x**

Chart 2.0.0 of Anthropic's Helm chart for Claude Platform MCP tunnels (research preview) asks 1.x users for two changes. Before upgrading, move the `tnl_...` tunnel ID in `values.yaml` to `tunnel.id` and delete the old `api.wif.tunnelId` key:

```yaml
tunnel:
  id: tnl_...
```

The second change happens in the Console, where the federation rule's scope goes from `org:manage_tunnels` to `workspace:manage_tunnels`.